An `instanceof` chain for Claude TypeScript SDK errors is arranged from the most specific class down to the least specific. The narrow classes lead and `Anthropic.APIError` closes the chain, since every other class extends it and would satisfy its test too.

```typescript
try {
  const response = await client.messages.create({
    model: "claude-opus-5-6",
    max_tokens: 16000,
    messages: [{ role: "user", content: "Hello" }],
  });
} catch (error) {
  if (error instanceof Anthropic.BadRequestError) {
    console.error("Bad request:", error.message);
  } else if (error instanceof Anthropic.AuthenticationError) {
    console.error("Invalid API key");
  } else if (error instanceof Anthropic.RateLimitError) {
    console.error("Rate limited - retry later");
  } else if (error instanceof Anthropic.APIError) {
    console.error(`API error ${error.status}:`, error.message);
  }
}
```